**Q: My company invited me to its Claude Team organization. I have a personal Claude profile with artifacts on it. Does joining affect them?**

It depends on what you choose when you join a Team or Enterprise organization. If you keep both accounts, nothing changes.

If you choose to use only the organization, the artifacts on your Claude profile come off it, their public links stop working, and you can't add them back. Your username and the profile itself stay with you. Keeping both accounts is the option that leaves your artifacts and their links as they are. Claude profiles, the pages at claude.ai/u/your-username, are in beta on Ultra plans.